Intelephense is the PHP language server that the php-lsp plugin for Claude Code relies on, and it is installed globally as the package `intelephense`. With npm, the command is:

```bash
npm install -g intelephense
```

The alternative uses yarn:

```bash
yarn global add intelephense
```

Either command is enough. For Claude Code to use the server in PHP files, php-lsp must also be enabled and `intelephense` must be on the `PATH`.